# `allowedPluginMcpServers` and name-based `"allow"`

`allowedPluginMcpServers` is the Claude Desktop on 3P setting that limits the addresses plugin MCP servers can use. It matters because an `"allow"` tool permission is matched on the server's name and ignores its address. A single `"allow"` therefore covers a server with that name in every plugin from the organization's marketplaces, wherever that server points.